**Several of us review Claude's security setup and we keep duplicating work. Does Claude Enterprise give admins somewhere to do the review together?**

It does, through attestations in the security center. The security center is the Claude Enterprise page in Organization settings that compares your settings with Anthropic's recommended configuration, and it was announced in beta on November 5, 2026. Attestations are a shared workspace there for security reviews. Your admins can go through the process together once and keep the results in one place: they record the current state of each control, accept risks, and flag issues.